Convinced that he has mistyped something, the developer of a board-game rules assistant rewrites his field filter four times. Each time he runs the agent listing in his terminal, every agent shows up with every field, and his cap of three results makes no difference either.

The likely culprit is not his syntax. At a terminal, an Anthropic CLI (`ant`) list command without `--format` opens `explore`, an interactive terminal interface. On lists and streams, `explore` disregards three flags: `--transform` (the GJSON path that selects fields), `-r` (unquoted strings) and `--max-items` (the cap on total results).

For a list, he adds `--format json`, and the flags take effect:

```sh
ant beta:agents list --transform '{id,name,model}' --max-items 3 --format json
```

The `beta:` prefix is there because agents are a beta Claude API resource.